A finance-minded owner of several car washes is cautious about AI summaries. His monthly staff report takes several steps to assemble, and he asks what keeps an assistant from getting the summary wrong along the way.

His business uses Oneteam, and Oneteam's connector for Claude includes a feature aimed at this worry: a built-in reporting guide, listed among its tools as `get_reporting_guide`. According to Oneteam, the guide "walks Claude through multi-step report flows so summaries stay accurate." The accuracy claim is Oneteam's own.

The guide belongs to the connector's reports and analytics features, through which Claude can query engagement metrics and user counts over time, per-community statistics, performance reviews and survey results. When the owner asks Claude for a report that needs several steps, the guide is there to lead Claude through the flow. It is built into the connector, so he doesn't have to write it himself.